# How to Handle Bounds, Nulls and Absent Fields in Beta Messages API Objects

Code that models types from the Claude Platform's beta Messages API has to respect numeric limits and missing values. These steps cover two memory tool commands and the `BetaMessageDeltaUsage` object.

1. **Check array length on `view`.** `BetaMemoryTool20250818ViewCommand` takes a `path` to a directory or file. Its `view_range` line range is optional, but when supplied it has `minItems: 2` and `maxItems: 2`, so exactly two numbers are allowed.

2. **Check the line number on `insert`.** `BetaMemoryTool20250818InsertCommand` inserts `insert_text` into the file at `path`, at the line given by `insert_line`. That number must be 1 or greater.

3. **Allow null in usage counts.** In `BetaMessageDeltaUsage`, the cumulative `input_tokens`, `cache_read_input_tokens` and `cache_creation_input_tokens` have a minimum of 0 and can be null. The cumulative `output_tokens` is typed as a plain number. Two nested fields are nullable as well: `iterations` (`BetaIterationsUsage`, usage per iteration) and `server_tool_use` (`BetaServerToolUsage`, the count of server tool requests).

4. **Expect `fallback_credit` only under its conditions.** This field (`BetaFallbackCreditUsage` or null) states the outcome of a presented `fallback_credit_token`. It appears on every response to a non-batch request that carried the token, whichever of the two redemption modes applies, and is absent otherwise. Batch items have no outcome object, since they accept and ignore the token.

5. **Read billing from `output_tokens`.** That figure is the inclusive, authoritative total for billing. The nullable `output_tokens_details` (`BetaOutputTokensDetails`) is a read-only breakdown by category for observability, showing for instance how many billed output tokens went to internal reasoning that may have been summarized before being returned.